An apartment-hunting agent queries listing sites again and again, and each lookup leaves a bulky result in the conversation. After an hour of searching, the history nears the token limit, filled largely with listings that the user rejected long ago. The developer has been trimming messages with a crude cutoff.

Context editing on Claude Platform provides strategies to manage conversation context automatically. It launched in beta on September 29, 2025, and the initial release supported clearing older tool results and calls when approaching token limits. That matches the agent's problem, because the stale listings are older tool results and the lookups that produced them are older tool calls. The developer can rely on this clearing in place of the cutoff. A second strategy, thinking block clearing (`clear_thinking_20251015`), was added on October 28, 2025.